Users on Claude Free, Pro or Max may want to know what personal data is collected when they dictate in the Claude mobile apps, or whether Claude makes use of their location. Anthropic treats these as two questions and gives each its own article. The dictation article and the location article are both in the Consumers collection at privacy.claude.com, the Anthropic Privacy Center.